# Workshop Q&A: new messages, new instructions and shorter history in Ruby

These questions came up in a session on the Ruby SDK's tool runner (beta), which loops through Claude's tool calls automatically. Attendees had built a runner like this:

```ruby
runner = client.beta.messages.tool_runner(
  model: Anthropic::Model::CLAUDE_OPUS_5_6,
  max_tokens: 1024,
  max_iterations: 10,
  tools: [GetWeather.new],
  messages: [{role: "user", content: "What's the weather in San Francisco?"}]
)
```

**Can I pause after one turn?** Call `runner.next_message`. By the time it returns, the runner has appended that turn's assistant message and tool result to `runner.params[:messages]`. Finish later with `runner.run_until_finished`.

**How do I add a user request at the pause?** Use `runner.feed_messages({role: "user", content: "Also check Boston."})`, remembering that it expects a splat rather than an array. If the longer answer needs room, `runner.params.update(max_tokens: 2048)` alters the parameter in place.

**What if I want to change Claude's instructions?** Leave the system prompt that was already sent untouched. Take over the message history and append a system message after the turn's tool results. This route is open only on models that support mid-conversation system messages and tool changes.

**What counts as taking over in Ruby?** Location decides it. Reassigning `runner.params[:messages]` or calling `feed_messages` takes over only from inside an `each_message` or `each_streaming` block. Calling `feed_messages` between `next_message` calls doesn't.

**The history has grown after many follow-ups. Can I trim it when I choose?** Call `compact_before_next_turn`, and the runner compacts (shortens) the conversation before its next turn. The helper needs a beta header, and it won't work on a runner whose `context_management` has a `compact_20260112` entry, which is the setting for compaction at a token threshold.